**A briefing between an engineer and a budget owner about Claude on Agent Platform**

*The two are preparing to adopt Claude Opus 5.6 on Claude Models on Google Cloud (Google managed).*

**Budget owner:** Whose name is on the invoice?

**Engineer:** Google Cloud's. Its "Generative AI pricing" page has the prices, and they also vary with the endpoint type we pick: global, multi-region, or regional.

**Budget owner:** Suppose usage grows past our limits.

**Engineer:** Google Cloud runs rate limits and quotas for this offering. We would follow its "Quotas for Anthropic Claude models" page to ask for an increase.

**Budget owner:** Who sets the rules for our data?

**Engineer:** Data handling is governed by Google Cloud. There is also a group called Covered Models, which require 30-day data retention unless a customer qualifies to use them with zero data retention. Claude Opus 5.6 is one of them, and our account team can say whether we qualify.

**Budget owner:** How do we satisfy that requirement?

**Engineer:** For Claude Opus 5.6, by turning on data sharing. Anthropic then has access to our prompts to that model and its responses. A customer that needs zero data retention keeps data sharing off and talks to its Google Cloud or Anthropic account team. For any other Covered Model, we would open its page from "Anthropic's Claude on Google Cloud models" and follow the steps to enable it.

**Budget owner:** Can we keep our own record of the traffic?

**Engineer:** Yes, Agent Platform's request-response logging service captures prompts and completions. Switching it on gives Google and Anthropic no access to our content. Anthropic suggests retaining at least the last 30 days to understand activity and look into possible misuse.